The variance-commentary skill belongs to the month-end-closer agent plugin in Anthropic's GitHub repository anthropics/financial-services. Its job is flux commentary, meaning written explanations of why account balances moved, for every P&L (profit and loss) and balance-sheet line that is over threshold. Each line is compared in two directions: current period against prior period, and current period against budget. The skill is intended for the month-end close package and for management reporting.